**Q: My terminal fills with different colors when I run `python -m computer_use`. What am I looking at?**

In the computer-use-best-practices demo from Anthropic's claude-quickstarts repository, the streamed output has four kinds of content. Dim text is the model's thinking, cyan lines are tool calls, yellow lines are tool results, and there is also a `[usage]` line. The run prints a path in the form `trajectory: runs/...` as well. The demo's `first-run` skill, which guides new users through their first run, tells Claude to narrate what this output means while the task is running and to point out the `trajectory: runs/...` path once the run finishes.